**Why an MCP server has to declare who may cache its results**

User-specific data could end up cached unintentionally if the Model Context Protocol (MCP) assumed a caching scope on a server's behalf, and for older servers no assumed value is safe. SEP-2549 "TTL for List Results" therefore puts the decision on the server, which must state its intent explicitly. It does so through the required `cacheScope` field, set to `"public"` (no user-specific data) or `"private"` (only the requesting user's client may cache). The proposal was created 2026-04-09 and has Final status; protocol changes after finalization are tracked in the current specification.